A freelance photographer has put together a pitch for a hotel chain with Claude's help. He knows pictures well but is unsure whether the layout, the wording and the order of his argument hold up, and nobody is around to review it before he sends it. Docfarm, a plugin in the Claude marketplace, offers feedback at that stage. It gives instant scores and targeted suggestions in three areas: design, content and storyline. These are meant to be used before the document is sent, so the photographer can get a score, read the suggestions and revise first. Docfarm's listing describes the aim in school-grade terms, as turning an artifact (the thing built with Claude) "from a D into an A+." That phrase is Docfarm's own description of the feature.